The output of `ant messages create`, a command of the Claude API's `ant` CLI, is the full Messages API response object in JSON. It identifies the message with `model`, `id`, `type` and `role`, holds the reply in a `content` array of blocks, and reports `stop_reason` and `usage`. A sample from `claude-opus-5-6`, with `usage` abbreviated:

```json
{
  "model": "claude-opus-5-6",
  "id": "msg_01YMmR5XodC5nTqMxLZMKaq6",
  "type": "message",
  "role": "assistant",
  "content": [
    {
      "type": "text",
      "text": "Hello! How are you doing today? Is there something I can help you with?"
    }
  ],
  "stop_reason": "end_turn",
  "usage": { "input_tokens": 27, "output_tokens": 20 /*, ... */ }
}
```